**Hi! I'm new to all this. If I add the Ultipa MCP server to Claude, what sort of things could I just ask for in plain English?**

According to Ultipa's listing in the Claude marketplace, its Model Context Protocol (MCP) server covers four kinds of work, all through natural language. You can provision and operate instances, run GQL queries and graph algorithms, manage backups and firewall rules, and view metrics and billing. In practice that means you describe the task to Claude, such as asking it to set up a new instance or show your billing, and the request goes through the Ultipa server. The listing applies this to Ultipa Cloud and to self-managed Ultipa GQLDB instances.